**Who still owes money this week?**

Every Monday, a collections clerk at a software company has to decide which clients to chase. The hard part is the first step, which is working out which bills in Sequence remain unpaid and which have passed their due date.

Invoice tracking is one of the key features of the Sequence connector for Claude. The connector can review invoices to find outstanding and overdue revenue, which is the information the clerk needs for his call list. Its invoice tools include `getInvoice`, `listInvoices` and `getOutstandingInvoices`.

Because the connector lets Claude work with Sequence billing data in response to plain-language questions, he can ask something like "Which invoices are outstanding, and which of those are overdue?" and skip building the list from an export.